Water sampling drones at a fish farm fly when an agent requests a reading. The ground station rebooted mid-flight, found an unanswered request in the session history, and launched a second drone for the same pond.

An unanswered call doesn't mean unstarted work. In a Claude Managed Agents session with async tools (beta header `managed-agents-2026-04-01`), the client keeps its own record of the calls it started. After reconnecting and narrowing the history down to the calls that still wait, it checks each one against that record and doesn't start a recorded call again.

If the first drone is still flying, the station sends the result once it has the reading. If the reboot lost the work, it sends an error result, a `user.custom_tool_result` event with `is_error` set to `true`, saying the outcome is unknown.